**How to serve the new certificate on Helm for a Claude Enterprise MCP tunnel**

Use these steps when setup added a new certificate authority (CA) to an MCP tunnel whose Helm install worked before, and you are switching the install to that CA. Research preview tunnels need release 3.0.0 or later. Have OpenSSL 3 available, and work against the cluster that runs the install. The commands assume the name `mcp-tunnel`; substitute your install name if it differs.

First, choose your working directory with care. The first command writes `ca.crt` there and replaces any file that already has that name.

Next, run both commands:

```bash
kubectl -n mcp-tunnel get secret mcp-tunnel -o jsonpath='{.data.ca\.crt}' | base64 -d > ca.crt
kubectl -n mcp-tunnel get secret mcp-tunnel -o jsonpath='{.data.tls\.crt}' | base64 -d |
  openssl verify -no-CApath -no-CAstore -CAfile ca.crt &&
  kubectl -n mcp-tunnel rollout restart deployment/mcp-tunnel &&
  kubectl -n mcp-tunnel rollout status deployment/mcp-tunnel
```

Both certificates come from the `mcp-tunnel` Secret. The second command tests whether the stored CA signed the stored server certificate, `tls.crt`, and the deployment restarts only when that test succeeds. If you don't see `OK`, go no further and revoke nothing.

After the rollout, print the install's CA fingerprint. Ask an Owner (Owner or Primary Owner in claude.ai) to compare it with the CA that setup added. A mismatch means you revoke nothing and instead replace the CA that setup created. On a match, wait for every old pod to be gone, and then test the tunnel with a tool call.